**How many vendor sites did that request visit?**

Couples using a wedding-planning app share links to venues and caterers for Claude to compare. The developer wants a per-request log of how many fetches were made, and currently estimates it by counting URLs in the couple's message.

The Messages API reports the number itself. When a request uses the web fetch tool, which retrieves webpages and PDFs, the response's `usage` field contains a `server_tool_use` object, and its `web_fetch_requests` value is the count of web fetches:

```json
{
  "usage": {
    "input_tokens": 25039,
    "output_tokens": 931,
    "server_tool_use": {
      "web_fetch_requests": 1
    }
  }
}
```

Here the request made one fetch. The app can log `web_fetch_requests` next to `input_tokens` and `output_tokens` and drop the URL-counting code. To cap fetches rather than only count them, the tool definition accepts `max_uses`, which has no default limit.